**Q: The artifacts in my Claude export are just links. What do I need to open them, and how do I get a copy I can keep?**

To open one, sign in with an active Claude account that has access to that artifact. If the artifact is no longer available, its link won't open at all. For a copy of your own, open the artifact and use its export or download option, where one is available. Keep in mind that the downloaded or exported copy may leave out the artifact's saved data.